"AI Capabilities and Limitations" is a course offered on Claude Academy, the learning site at academy.claude.com. It runs to 13 lessons, which move from introductory material through four core topics to a pair of wrap-up lessons. After the lessons, the course closes with a Course Quiz and a completion badge.